**Q: We're on a Team plan. Am I right that what we put into Claude Science isn't used for model training by default?**

You are right. On Team and Enterprise plans, Anthropic by default doesn't use your inputs or outputs to train its models. Claude Science runs in Claude, so its chats and files are stored under the same data policies as the rest of your Claude account. People on Free, Pro, Max and Ultra plans can view their own settings at Settings > Privacy. Anthropic publishes one explanation of its data handling for Team and Enterprise plans and another for Free, Pro, Max and Ultra plans.